Handling and analyzing media for a video edit in Claude is the area covered by these thirteen tools:

```
caption_from_transcript
capture_web_page
detect_scenes
detect_silence
download_media
filmstrip
grab_frame
list_media
look
matte_media
measure_loudness
probe_media
process_audio
```

Their names refer to scenes, silence, loudness, audio, frames, captions, web pages and media. They are part of the tool list for Cardboard, an AI video editor offered as a plugin in the Claude marketplace.